**I'm an Owner, and I expected the HIPAA configuration to block bypass permissions mode in Claude Code. A developer just showed me it running. Is that a BAA problem?**

It isn't a coverage problem. Bypass permissions mode, one of the modes that let Claude act with fewer approvals from the member, is covered under Anthropic's Business Associate Agreement (BAA) in a Claude Enterprise organization with the HIPAA configuration applied. This holds for Claude Code in the terminal and in the Code tab of Claude Desktop. The mode is available unless managed settings turn it off. "Covered" means only that your BAA applies. Whether to allow the mode is your organization's decision, and managed settings are how you disable it.